An operations engineer on call at a utility company needs to inspect one past change to an agent's saved notes. He has only a terminal and temporary AWS credentials in environment variables.

Plain curl can call the beta Retrieve a Memory Version endpoint of the Claude API on Amazon Bedrock, with the request signed using AWS SigV4:

```bash
curl https://bedrock.$AWS_REGION.amazonaws.com/anthropic/v1/memory_stores/$MEMORY_STORE_ID/memory_versions/$MEMORY_VERSION_ID \
    -H 'anthropic-version: 2026-10-21' \
    -H 'anthropic-beta: managed-agents-2026-04-01' \
    --aws-sigv4 "aws:amz:$AWS_REGION:bedrock" \
    --user "$AWS_ACCESS_KEY_ID:$AWS_SECRET_ACCESS_KEY" \
    -H "x-amz-security-token: $AWS_SESSION_TOKEN"
```

The `--aws-sigv4` flag names the region and `bedrock`, `--user` carries the access key ID and secret access key, and the `x-amz-security-token` header carries the session token. The region appears in both the hostname and the signing string. He sets `MEMORY_STORE_ID` to a `memstore_...` ID and `MEMORY_VERSION_ID` to a `memver_...` ID, and the call returns that single history entry.